**Q: We no longer need our MCP tunnel. What's the right order for shutting it down?**

Decommissioning a deployment of MCP Tunnels, the private beta that links Claude to MCP servers inside your network, has four steps in this order:

1. Get the tunnel ID.
2. Stop the deployment.
3. Archive the tunnel through the Tunnels API.
4. Remove the stored credentials.

The ID is needed for the archive call, and it is kept with the credentials that you delete in the last step. For a Helm deployment on Kubernetes, read it from the Secret:

```shell
TUNNEL_ID=$(kubectl get secret mcp-tunnel -n mcp-tunnel \
  -o jsonpath='{.data.tunnel-id}' | base64 -d)
```

With Docker Compose, read it from the data directory:

```shell
TUNNEL_ID=$(sudo cat tunnel-data/tunnel-id)
```